**`screenshot` error reply for an unavailable display**

`screenshot`, one of the 17 member tools in Claude Platform's `computer_toolset_20260801`, is normally answered with an image block. If capture fails because the display is locked or unavailable, answer with text in an error result instead, inside a `user` message. Replace `<id>` with the `id` of the `screenshot` call:

```json
{
  "role": "user",
  "content": [
    {
      "type": "tool_result",
      "tool_use_id": "<id>",
      "toolset_name": "computer",
      "content": "Error: Failed to capture screenshot. Display may be locked or unavailable.",
      "is_error": true
    }
  ]
}
```